An architect wrote a small program that reads drawing files on her laptop, and her Claude plugin launches it so Claude can use its tools. A partner at the firm adds the plugin, tries it in chat on claude.ai, and finds the tools missing.

A tool server that the app starts as a command is called a local MCP server. In a plugin, it loads in two places: Claude Code, and Cowork sessions that run on the person's own computer. Chat ignores it.

The partner can use the tools by switching to Claude Code or to a Cowork session running on his computer. If chat users must have tools, the kind of server that chat supports is a remote MCP server referenced by URL in `.mcp.json`. It appears under **Connectors** on the plugin's page and works once the person adds or connects it.